Halfway through building a spreadsheet to decide which clients qualify for no-retention handling, a developer at a lab-notebook startup finds a message from Anthropic: the startup's clients are to apply to Anthropic directly. The product runs Claude on Amazon Bedrock.

That message changes the path, and the spreadsheet isn't needed. A company told that its end customers (its own clients) apply directly for zero data retention (ZDR) follows a separate process, called "Let end customers apply for zero data retention", and doesn't check eligibility itself. On Amazon Bedrock, these end customers become eligible only after Anthropic approves them. The startup's job is to send each client an enrollment link and then check for approval. A client that has received a link but hasn't been approved by Anthropic is not yet eligible.